**Forum thread: hiding answer keys from a browsing agent**

**Question.** My TypeScript agent uses the beta browser toolset in the Anthropic SDK to work through practice quizzes. Some pages print the answer key at the bottom. Can my driver class, `MyBrowser`, mask it before Claude reads the page text?

**Accepted answer.** Yes. Subclass the driver, override `execute`, and change the result after the parent call returns. `redact` below is a function that you write.

```typescript
import type { BetaToolsetCallContext } from "@anthropic-ai/sdk/helpers/beta/toolsets";
import type {
  BetaBrowserMemberInput,
  BetaBrowserMemberName
} from "@anthropic-ai/sdk/resources/beta";

class QuizBrowser extends MyBrowser {
  protected override async execute(
    ctx: BetaToolsetCallContext,
    name: BetaBrowserMemberName,
    input: BetaBrowserMemberInput
  ) {
    const result = await super.execute(ctx, name, input);
    return name === "get_page_text" ? redact(result as string) : result;
  }
}
```

Watch the imports. `BetaToolsetCallContext`, the type of `ctx`, comes from `@anthropic-ai/sdk/helpers/beta/toolsets`. The types of `name` and `input` come from `@anthropic-ai/sdk/resources/beta`.

**Reply.** When does my override run relative to my URL policy?

**Answer.** The URL policy, the file policy and `confirm` all go first. Your code ahead of `super.execute` runs next, then the parent's `execute`, then your code after it. Your masking sits in that last step. If you ever edit `input` ahead of the parent call, remember that the checks have already run and the SDK doesn't repeat them on the edited input.

**Reply.** Is the subclass all I need?

**Answer.** No. A driver has two customization points, the `execute` override and the `configs` constructor option that switches members (toolset actions such as `navigate`) on or off. Overriding `execute` makes the SDK treat all members as implemented. Use `configs` to disable every member that `MyBrowser` doesn't serve, or Claude will be offered actions your driver can't perform.